**Why Anthropic learns of an outbound request before the host does**

In a Claude Tag self-hosted environment, sessions run on runners inside your network, yet Anthropic can still be told about their HTTP and HTTPS requests before the target host receives anything. This happens when the traffic passes through a self-hosted Agent Proxy, a public beta component that you operate yourself. That proxy describes the request to Anthropic in a message called a check, and forwards the request only afterward. Traffic bound for the Anthropic API can pass without its own check.